**Indication, past performance and study criteria as a basis for site ranking**

Indication, past performance and various study criteria are the basis on which one Medidata tool for Claude puts clinical trial sites in ranked order. The ranking serves Intelligent Trials customers who are planning a protocol and want a prediction of which sites fit enrollment goals. That tool is Predictive Site Ranking, which the Claude marketplace lists as one of two tools in Medidata's MCP Connector for Claude.